**Troubleshooting: three lookups that get confused when investigating Claude Sonnet 5**

*Symptom: a tester reports on Claude Sonnet 5 answers seen on claude.ai, and you want to know what instructions the model had there.*
Those instructions form a system prompt, the standing text that frames a model's conversation. Anthropic publishes the one that Claude Sonnet 5 uses on claude.ai and in the Claude apps, and it sits among the Claude Platform release notes at https://platform.claude.com/docs/en/release-notes/system-prompts/claude-sonnet-5. Read it next to the prompt your own application sends so that you can see where the two differ.

*Symptom: you searched that system prompt for safety test results and found none.*
The names are similar, but the system card is a separate publication. For Claude Sonnet 5, the safety evaluations and the deployment decisions are covered by the system card at https://www.anthropic.com/claude-sonnet-5-system-card. It is hosted on www.anthropic.com rather than on platform.claude.com.

*Symptom: logs from two platforms show different model strings, and you are unsure whether both refer to Claude Sonnet 5.*
A model ID is the string that selects a model, and it varies by platform. Claude Sonnet 5 is `claude-sonnet-5` on the Claude API, Microsoft Foundry, Claude Platform on AWS, and both the Google managed and Anthropic managed Claude Models on Google Cloud offerings. Amazon Bedrock uses `anthropic.claude-sonnet-5`, and Amazon Bedrock (bedrock-runtime) uses `global.anthropic.claude-sonnet-5`. When the question goes further, into how model IDs, aliases and pinned snapshots work, turn to "Model IDs and versioning" at https://platform.claude.com/docs/en/about-claude/models/model-ids-and-versions.

Claude Sonnet 5 is a legacy model that remains available, and Claude Sonnet 5.6 is the current Sonnet model. Confirm which of the two a report concerns before opening either Claude Sonnet 5 publication.